# When nobody is at the keyboard: Claude Code 2.1.361 scenarios

Prompts are a problem when the person who should answer them is away or remote. Claude Code 2.1.361 (January 6, 2027) changed four such situations.

*A symlink write waits for approval.* The session is in the terminal in auto mode, one of the modes a session can run in. After 4 idle minutes at that prompt, Claude was changed to carry out the remaining work and then raise the question again. Setting `CLAUDE_CODE_DISABLE_AWAY_TIMEOUT=1` switches the behavior off.

*A session begins on claude.ai but runs on your machine.* This is the arrangement that `claude remote-control` provides. Such sessions were changed to use auto mode under two conditions: auto mode is your computer's default, and you pick no mode.

*An artifact is published through a symbolic link.* The approval card for this could not always be approved from a remote session. The Artifact tool therefore stopped asking. It refuses the publish and tells Claude to try again from the real path.

*Other Claude sessions send many messages.* Claude was changed to complete the task in hand, and to let scheduled tasks start, before it answers them. When you return to a prompt for a held message, it shows as much text as fits and Ctrl+O reveals more. Pressing a key or clicking restarts the `dialogExpiry` wait.